Aisha, a platform engineer at an online bookstore, is filling in the cloud console form for a new VM. The identity field already shows her cloud's default account, and she is about to leave it that way.

The VM is meant for the self-hosted Agent Proxy, a public beta piece of Claude Code self-hosted environments that sits between runners and the hosts their sessions call. For this machine the default account is the wrong choice. Aisha has two acceptable options. She can give the VM no cloud identity at all. Or she can create an identity that belongs to the proxy's VM and grant it only what the proxy needs.

If she takes the second route, the proxy's cloud identity counts among the identities sessions can use, so its rights must not open a path to the proxy's, runners', or orchestrator's machines, disks, or secrets.